The Scale tier carries the highest standard rate limits on the Claude API and is meant for production workloads. Below it sit the Build tier, with increased limits for growing applications, and the Start tier, with entry-level limits for getting started. Rate limits affect how many requests you can make. Going beyond Scale requires contacting Anthropic's sales team.